**Giving individual users their own Claude for M365 configuration**

Some deployments of the Claude Office add-ins on third-party platforms need settings that differ from one person to the next. If each user should have particular MCP servers, skills or dynamic config, a bootstrap endpoint serves that purpose, and `/claude-for-msft-365-install:bootstrap` builds it. If connection values are what vary by user, they are written through Microsoft Graph extension attributes by `/claude-for-msft-365-install:update-user-attrs`. Installing the `claude-for-msft-365-install` plugin makes these two slash commands available.